**Q: Made a deck with Claude last week and closed the window. Do I need to dig through old chats to get it back?**

No digging is needed. In Claude Desktop for Claude for Government, click **Artifacts** in the sidebar, then click the design or deck to open it. That page is where work from Design and Slides, a beta feature, can be found again. If you have Cowork, expect more entries there, because the **Artifacts** page then also lists your other artifacts, the interactive pages that Claude builds for you. Look on the same computer where you made the deck, since designs and decks are kept on that computer and are available only there.